**Keeping domain tests alive after a subagent is folded**

A skill that replaces a subagent can inherit the tests written for that subagent. Where such an eval existed, it is retargeted so that it scores the main agent, stored beside the new skill, and treated from then on as belonging to the skill. Running it stays the job of the team that owns it. This is the last item in the measurement list of Step 3, "Fold a subagent into the main agent", in Anthropic's single-agent-loop-kit.